**Hi, I'm filling in the Azure settings to use our Key Vault key with Claude Platform. All I was handed is the vault's short name. Can that go straight into `vault_uri`?**

That field wants the vault URI, which has the form `https://<your-vault-name>.vault.azure.net/`, so the short name is only one piece of it. You'll also need `tenant_id`, which is the tenant ID of the vault, plus the name of the key. Adding the customer-managed encryption key (CMEK) through the Admin API with the Python SDK then looks like this:

```python
import anthropic

client = anthropic.Anthropic()

external_key = client.organization.external_keys.create(
    display_name="<friendly-name>",
    geo="us",
    provider_config={
        "type": "azure",
        "vault_uri": "https://<your-vault-name>.vault.azure.net/",
        "key_name": "<your-key-name>",
        "tenant_id": "<your-tenant-id>",
    },
)
```